"Search and explore skill-building resources" is the tagline of a plugin that can be added to Claude. It belongs to Udemy Business, whose page in the Claude plugin marketplace sits at claude.com/marketplace/plugins/udemy-business. Someone who wants to look through skill-building material with Claude can open that page and follow its "Add to Claude" link.